Each turn of a Python chat loop that should survive a long conversation with Claude Opus 5.6 can be written as below. The request carries the beta header and the `compact_20260112` edit, and the last line saves the whole response content, summary block included.

```python
client = anthropic.Anthropic()
messages = [{"role": "user", "content": "Help me plan a data migration"}]

response = client.beta.messages.create(
    betas=["compact-2026-01-12"],
    model="claude-opus-5-6",
    max_tokens=16000,
    messages=messages,
    context_management={"edits": [{"type": "compact_20260112"}]},
)

messages.append({"role": "assistant", "content": response.content})
```

This pattern is the minimal use of threshold compaction, a beta feature of the Claude Messages API.